**Q: I set `scheduledTasksEnabled` to `false` in Claude Desktop on 3P, but a user still sees a couple of tasks listed in Code. Did the setting fail? And can people get around it with `/loop`?**

The setting worked. With `scheduledTasksEnabled` at `false`, no scheduled task starts in either tab of Claude Desktop on 3P, and Code hides its list of scheduled tasks. The exception is what your user is seeing: tasks saved on the device stay listed until the user deletes them. They remain visible, but they don't start.

`/loop` isn't a way around it. Code sessions start without Claude Code's in-session scheduling tools when the key is `false`, so the `/loop` command can't schedule recurring work.